**A teammate insists that federated auth for the Claude API only works if you deploy SPIFFE. Our nightly report generator is registered as a service application in Okta. Is it out of luck?**

Your teammate is mistaken. Workload Identity Federation (WIF), the feature that lets a workload reach the Claude API with a short-lived token from your own identity provider, can federate Okta service application identities. The report generator's Okta identity is therefore one that WIF accepts. SPIFFE, the CNCF standard for workload identity, is a separate route into the same feature.

Setup instructions are in Anthropic's guide "Use WIF with Okta" at https://platform.claude.com/docs/en/manage-claude/wif-providers/okta. Learn the three WIF concepts before starting: service accounts, federation issuers, and federation rules.